**Q: Odd one: a refusal came back with no token in `stop_details`. Bug? And is it harmless to just retry without it?**

It isn't a bug. With fallback credit, the beta Messages API feature (`fallback-credit-2026-07-01`) that makes a retry on another Claude model cheaper, some refusals simply have no token. Treat `stop_details.fallback_credit_token` as optional in your code. In the Python SDK, `fallback_credit_token=token or anthropic.omit` leaves the parameter out when there's nothing to send.

Retrying is possible, though not necessarily harmless to your bill. A retry sent without a token can run server tools again and charge for them again. If the refused request used server tools, weigh that cost before you resend it automatically.